**Q: We route Claude Code through a slow gateway. How long does it wait for a first response, and what does it do when the gateway returns a 400 with no clear reason?**

Claude Code 2.1.347 changed both behaviors. On custom base URLs, gateways, Bedrock, Vertex and Foundry, the wait for a first response ends at 5 minutes instead of 5 to 6. To wait longer, raise `CLAUDE_STREAM_IDLE_TIMEOUT_MS`.

For unexplained 400 errors behind gateways and on Bedrock, Vertex and Foundry, Claude Code retries once and then turns off optional API features. Those features stay off until you run `/clear`.